**What happens to a malformed server entry in a plugin's `.mcp.json`**

A Claude Code plugin can define MCP servers in its `.mcp.json` file, and each entry must match a schema. When an entry doesn't, Claude Code drops that server and records the problem in the debug log produced by `claude --debug`. The line to search for in that log is:

```text
Invalid MCP server config for <server> in <path>
```